**Our coordinator asked what "quality assurance" will cover in a protocol drafted with the clinical-trial-protocol skill. What goes in there?**

Section 10.8 in the skill from anthropics/life-sciences groups quality assurance (QA) into three areas. The first is standard operating procedures (SOPs): sponsor SOPs, site SOPs and required training on them. The second is training, which includes a site initiation meeting attended by all investigators and coordinators, protocol training, training on the electronic case report form (eCRF) system, ICH-GCP (good clinical practice) training for all study staff, and training on intervention administration, especially for devices. The third is audits: periodic audits of sites by the sponsor's QA department and FDA inspections, which may be for cause or routine. Sites are expected to maintain inspection-ready study files.